**Is there a separate package or beta flag for the wait tool's types?**

*My editor can't find any type for `wait_20261101` in the Anthropic SDK that our project pinned a while back. Do I need an extra install, or some beta header?*

The likely cause is the pinned version. The latest version of the Anthropic SDK includes the types for async tools on the Messages API: the `status` field on `tool_result` blocks, whose value `"running"` keeps a slow call open, and the wait tool, which Claude calls when it has nothing to do until a result arrives. An older installed SDK may lack both. Async tools need no beta header of their own.

Moving to the latest SDK gives you the types. A coding assistant that finds them missing should ask you before it upgrades.